Someone on a free Claude account who wants several chats to draw on the same documents does not need a paid plan to do it. The feature for this is Projects, which every Claude user can use, paying or not. Five is the number to remember on a free account, because that is the most projects a free user can create.